**Four stages of questioning a deponent**

Questioning starts with background, moves on to locking in the good facts, then confronts the witness with the bad facts, and ends by boxing the witness in on the case theory. An outline ordered this way works as a map for the lawyer taking the deposition, and it is constructed from the case documents together with the theory. This four-stage picture comes from the deposition-prep skill, part of the litigation-legal plugin in Anthropic's anthropics/claude-for-legal repository on GitHub.